Last week Ravi, a database administrator, asked Claude Code about a slow query and pasted in a long query plan. Today, in a new session, he recalls that prompt from command history and sees only `[Pasted text #1 +120 lines]`, the placeholder Claude Code shows for a large paste. He wonders whether the plan itself is still attached.

Claude Code stores the content behind each `[Pasted text #N]` placeholder under `~/.claude/paste-cache/`. When Ravi resubmits the recalled prompt, the full pasted content goes out again, even though this is a later session.

The cache doesn't last forever. Files older than the `cleanupPeriodDays` value are deleted under Claude Code's retention sweep rules, so an old prompt can point at pasted text that no longer exists. If Ravi's paste has aged out, Claude Code shows a notification naming the missing paste when he submits.